**Q: Should I keep using `group_type` on rate limits in the Anthropic Go SDK?**

Plan to move off it. Version 1.74.0 of anthropic-sdk-go, released 2026-09-18, deprecated `group_type` and added `group` to rate limits. The new `group` comes with a `display_name`. That release marked `group_type` as deprecated and did not list it as removed.

Workspace rate limits gained more ten days later. Version 1.76.0 (2026-09-28) added `include_inherited` and `source` to them. If you are already editing your rate limit code, upgrading to 1.76.0 or later gives you `group`, `include_inherited` and `source` in one step.